A backend developer at a media company, Jun, moved every Claude setting out of the device profile and into the JSON that his configuration server returns. Most settings arrived on the laptops, but a few are being disregarded even though they are plainly in the reply.

The reply is a bootstrap response, the configuration that Claude Desktop on third-party (3P) fetches from a bootstrap server. Not every key can be delivered that way. The configuration reference labels some keys **MDM only**, and the app ignores those keys when they appear in a response.

Jun looks up each disregarded key in the configuration reference and checks for the **MDM only** label. Any key that carries it has to be set in the MDM (mobile device management) profile or in the local file on the device, so he moves those keys there.